The customer-escalation skill, included in Anthropic's customer-support plugin, gives two best practices on what support does after an issue has been handed off. First, support maintains ownership of the customer relationship even after escalating the technical issue. Second, support follows up proactively and does not wait for the receiving team to come to it. The skill sums up the ownership point as "Don't escalate and forget."